The settings that turn off thinking, or turn off up-front thinking, are model-dependent on the Claude API. Some Claude models accept such a setting, and they do so at some effort levels, where effort controls how many tokens the model spends. Other models reject it. Confirm support for the target model and the intended effort level before relying on either setting to reduce latency.